**Our chatbot logic for Claude is done. What's left before it's part of the support workflow? Short version, please.**

Two steps remain.

1. **Create an API wrapper.** Put a simple wrapper around your chatbot code so that it runs as an HTTP service. Flask and FastAPI are example frameworks for this.
2. **Build a web interface.** Implement a user-friendly web UI where customers interact with the Claude-powered agent.

The wrapper matters because a real-time Claude support chatbot requires an API service. While designing it, consider three characteristics the service could have: Server-Sent Events (SSE) for streaming responses from server to client in real time, caching to improve response times and cut unnecessary API calls, and context retention for users who navigate away and return.